**Briefing: Claude Opus 4.7 in Claude Code (April 2026)**

On April 16, 2026, Anthropic published "Best practices for using Claude Opus 4.7 with Claude Code". The article called Opus 4.7 the company's strongest generally available model to date for coding, enterprise workflows and long-running agentic tasks.

*Claimed gains.* Anthropic said Opus 4.7 handles ambiguity better than Opus 4.6, is much more capable at finding bugs and reviewing code, carries context across sessions more reliably, and can reason through ambiguous tasks with less direction. It also said Opus 4.7 outperforms prior models on long-running tasks, which suits it to work where supervision used to be the bottleneck: complex multi-file changes, ambiguous debugging, code review across a service, and multi-step agentic work.

*Token usage.* Two changes affect how many tokens Opus 4.7 uses. The tokenizer was updated, and the model tends to think more at higher effort levels, particularly on later turns of longer sessions. Swapping Opus 4.6 for Opus 4.7 can therefore take some tuning of prompts and harnesses before performance is at its best.

*New default effort.* Effort is an adjustable setting, and Claude Code's default for Opus 4.7 became xhigh, a new level between high and max that gives more control over the tradeoff between reasoning and latency on hard problems. Existing users who had not set a level by hand were to move to xhigh automatically, with manual adjustment still possible.

*Thinking.* Extended Thinking with a fixed thinking budget is not supported in Opus 4.7. Adaptive thinking is offered instead: thinking is optional at each step, and the model judges from context when more is needed, answering simple queries quickly and skipping thinking that would not help. Anthropic reported that adaptive thinking improved meaningfully in this release and that Opus 4.7 is less prone to overthinking.